**Which Claude model Anthropic aims at the hardest technical work**

For the hardest, longest-running technical work, the model Anthropic points to is Claude Fable 5.2. That positioning comes from the claude.com changelog, where a single entry introduced two names at once. The entry is titled "Claude Fable 5.2 and Claude Mythos 5.2", the second name being the same model offered to organizations in the Cyber and Life Sciences Verification Programs.